**I maintain the gateway in front of Amazon Bedrock. Developers used to report `API Error: Truncated event message received` in Claude Code, and after updating they get a complaint about an unexpected content-type. Is this a new problem, and what should I change?**

It is likely one misconfiguration with a new message. Before Claude Code v2.1.208, a gateway that transformed Bedrock's stream produced `API Error: Truncated event message received`, and only after the entire response had been buffered. From that version on, it shows up as the error saying the Bedrock streaming response has a content-type other than `application/vnd.amazon.eventstream`.

Configure your gateway to pass the `InvokeModelWithResponseStream` response body and its `Content-Type` header through unmodified. Look first for an intermediary that re-emits the stream as server-sent events, since that is a common cause.